The `user.define_outcome` event of Claude Managed Agents (beta) needs a rubric, meaning Markdown criteria that a grader scores the agent's artifact against. Developers who have never written one for their task can derive it from an example. The method has two steps: Claude analyzes an artifact already known to be good, and that analysis is turned into the rubric. The resulting Markdown can be passed inline as `{"type": "text", "content": ...}`, or uploaded once through `client.files.upload(...)` and referenced as `{"type": "file", "file_id": ...}` across sessions.